**Iterating on system prompt wording in a Python agent**

While tuning a system prompt, it helps to have each request use the latest text instead of the copy Claude Code recorded at the start of the session. The Claude Agent SDK for Python allows this on Claude Code CLI 2.1.257 and newer: add `"snapshot": False` to the system prompt dict, whether its type is `"preset"` or `"custom"`.

```python
ClaudeAgentOptions(
    system_prompt={"type": "custom", "prompt": "You are a release bot.", "snapshot": False}
)
```

On CLI releases older than 2.1.265, `append` and custom prompts were recorded only if `snapshot` was True.